Running Claude inside your own CI infrastructure is done through GitHub Actions, and this is supported for repositories on a GitHub Enterprise Server instance under Claude Code's Team and Enterprise plan support. Plan to build the workflow by hand. Manual setup is required there because the `/install-github-app` command is limited to github.com.